**Q: I've practiced privacy law long enough to see transfer rules shift under me. How does Anthropic's dpa-review skill guard against stale transfer advice?**

It sets three requirements. For international transfer research, the `dpa-review` skill in the claude-for-legal repository's privacy-legal plugin tells Claude to cite primary sources with pinpoint cites, to verify that they are current, and to flag uncertainty for attorney verification. The primary sources it names are regulation, Commission decision, regulator guidance and controlling case law.

The skill gives its reason: adequacy decisions, versions of the Standard Contractual Clauses (SCCs) and required supplementary measures change through new Commission decisions, court rulings and regulator guidance. These requirements apply when the Data Processing Agreement (DPA) under review contemplates cross-border data transfers.